**Worked example: an interrupted run of the clinical-trial-protocol skill**

A researcher wants a draft protocol for a medical device and uses the clinical-trial-protocol skill from Anthropic's anthropics/healthcare GitHub repository. She selects Full Protocol mode, which runs Steps 0 to 5 and saves progress in waypoints, the files in the `waypoints/` directory.

**First session.** No `waypoints/intervention_metadata.json` exists yet, so the workflow starts from Step 0 and collects the device information. In Step 1 the skill finds that the MCP (Model Context Protocol) server is unavailable. That server is required for protocol research and the skill has no fallback, so it displays an error with installation instructions and allows a retry after installation. She stops to install the server.

**Second session.** This time the metadata file exists. The skill loads it, reads the `completed_steps` array and resumes from the next incomplete step, which is Step 1. The earlier conversation is not needed, because each subskill (the instruction file for one step) is designed for step independence. A subskill reads only from waypoint files rather than conversation history, does not depend on conversation context from previous steps, produces complete output in a single execution and can run standalone. Steps 1 to 4 finish, and she chooses to exit at the menu shown after Step 4. Her protocol sections stay saved, and she can resume with Step 5 at any time.

**Third session.** Step 5 is the only step remaining. Claude reads and follows `references/05-concatenate-protocol.md`, which concatenates all section files into the final protocol document at `waypoints/protocol_complete.md`.